**Q: How do I make sure a slow `claude-opus-5-6` turn stays resumable on Claude Models on Google Cloud (Anthropic managed)?**

Shorten the server timeout, meaning the time the API works on one request, to between 15 and 29 minutes. On that platform a request can end once 30 minutes pass, and when it does you get no resumption token to continue the turn with. A lower timeout gives the turn a chance to pause before that point.

Send the Resumable Messages beta header, `resumption-2026-10-08`, and add this top-level field:

```json
"server_timeout_minutes": 25
```

With Resumable Messages (beta) enabled, reaching the timeout produces a 200 response with `stop_reason: "server_timeout"`, sometimes earlier than the value you set. If that response carries a token, resume it the way you would resume a `max_tokens` stop.